**Context and output limits for Claude Fable 5.2**

*How much text can I feed Claude Fable 5.2, and how long can one reply be? Is the big window something I opt into?*

Claude Fable 5.2 comes with a context window of 1M tokens, and that size is the default, so you don't opt in. On the output side, a single request can produce as many as 128k tokens.

Claude Mythos 5.2 has matching limits: 1M tokens of context by default and a ceiling of 128k output tokens for each request. When sizing Messages API calls, you can plan around the same two numbers whether you send `claude-fable-5-2` or `claude-mythos-5-2`.